# Troubleshooting: the model list is slow or incomplete in Claude Desktop on 3P

These entries apply to Claude Desktop on third-party (3P) when a self-hosted LLM gateway is the inference provider. "Discovery" means the app's call to the gateway's `GET /v1/models` endpoint to learn which models are available.

## The model list takes many seconds to appear at launch

The likely cause is a gateway that accepts the `/v1/models` request and then hangs. The delay lasts up to 30 seconds in Claude Desktop 19.56994.0 or later, and up to 10 seconds in earlier versions. An error response behaves differently: when discovery is on and the gateway returns an error, the app switches to the `inferenceModels` list immediately.

## `inferenceModels` is set, but the app still calls `/v1/models`

Look through the list for a bare tier alias such as `sonnet`. The app needs discovery to resolve that kind of name, so discovery stays on as long as the list contains one. Replace it with the full model ID that the gateway accepts. Also check `modelDiscoveryEnabled`, because a value of `true` keeps the call even when every entry is a full ID.

## The gateway lists a model that the picker does not show

If `inferenceModels` is unset, the picker is filled from the `/v1/models` response, filtered to IDs that are recognizably Claude. A model whose ID does not look like a Claude model is left out. To control the picker yourself, set `inferenceModels`, which replaces discovery with an explicit list of the IDs your gateway expects.